A high school robotics coach has a pocket computer fresh out of its box and wants it running programs before the afternoon club meeting, without learning each setup step herself. The m5-onboard skill, part of the cwc-makers plugin in the anthropics/claude-plugins-official GitHub repository, automates that cold start for a freshly plugged-in M5Stack ESP32 device: a Cardputer, Cardputer-Adv, Core, CoreS3 or Stick.

The skill covers four jobs in order. It detects the device on USB, identifies the model, flashes UIFlow 2.0 firmware, and pushes a bundle of MicroPython apps onto the device's `/flash/` directory. That last job is what makes the device boot into user software. The coach can add the plugin with this command:

```
/plugin install cwc-makers@claude-plugins-official
```